When the SDK, and not the application's own loop, continues a paused turn, each resuming request that the Claude API serves adds to the bill. Per-request settings such as `server_timeout_minutes` and a server tool's `max_uses` do not bound the full turn. The control for automatic resumption with Resumable Messages (beta) is the SDK's limit on resuming requests, which the developer should set.